A response struct in the Anthropic Go SDK defines fields for some properties, and whatever else the Claude API returns is held in a separate map. That map uses strings as keys and `respjson.Field` values, so its Go type is `map[string]respjson.Field`. You reach it through the struct's `JSON` field under the name `ExtraFields`. With `message` as the result of `client.Messages.New()`:

```go
extras := message.JSON.ExtraFields // map[string]respjson.Field
```

Properties that the struct does define have their own `JSON` entries, such as `message.JSON.ID`.